**Our teams are creating apps with Claude faster than I can keep track of. If they deploy on Vercel, how do I make sure each app sits behind our company login?**

Vercel Passport is the feature for this. According to Vercel's Claude Marketplace listing, Passport automatically gates every app behind your IdP, short for identity provider, the system that your organization uses to sign people in. Two words in that claim matter for your situation: the gating is described as automatic, and it is described as applying to every app. The listing places Passport under governing and securing apps created with Claude, next to Vercel Connect, which mints short-lived, scoped tokens tied to a user's permissions.